Matching a message to a customer is done with the log of message IDs that a platform offering Enterprise Frontier Safeguards (EFS) maintains. The lookup matters when the platform shares review material, since other customers' messages can appear alongside those of the customer whose user profile is named. Everything not sent with that profile has to be removed first. Only after this trimming should the customer see the EFS Safety Case.